**The risk of sharing one client ID between remote and local connectors**

Tenant-wide, direct read access to Microsoft 365 data is what any token for a client ID would gain if an admin added Microsoft Graph permissions to the remote connector's desktop client app. Normally that app's consent covers only the connector's scope, which limits its tokens to the connector service. To keep that limit in place, an administrator of Claude Desktop on 3P registers a second, separate Microsoft Entra public client app and uses it only for the local Microsoft 365 connector, which calls Graph from each device.